In the Claude API, adaptive thinking is used together with effort levels, the settings of the effort parameter that trade cost against quality. Its reference page, `https://platform.claude.com/docs/en/build-with-claude/adaptive-thinking.md`, covers three things: how to set adaptive thinking up, the effort levels, and usage examples written for Claude Opus 5.6. A team adopting adaptive thinking with that model can start from those examples.